**Q: A colleague told me `ClaudeForFoundationModels` is Anthropic's Swift client for the Messages API, so I planned to build raw Messages requests with it. Is that right?**

That description is mistaken. Claude for Foundation Models is not a general-purpose client for the Anthropic Messages API. The beta Swift package exposes Claude only as a provider for Apple's Foundation Models framework, along with the types that configure that provider.

In practice you create a `ClaudeLanguageModel` and talk to Claude through Apple's session API:

```swift
let model = ClaudeLanguageModel(name: .sonnet5, auth: auth)
let session = LanguageModelSession(model: model)
let response = try await session.respond(to: "Plan a 4-day trip to Buenos Aires.")
```

It fits apps built on `LanguageModelSession` for iOS 27, macOS 27, visionOS 27 or watchOS 27 (beta), where streaming, guided generation and tool calling work as they do with Apple's on-device model.